"Execute Tool" is the button in version 2 of the MCP Inspector that runs the selected tool of an MCP (Model Context Protocol) server. The same button carried the label "Run Tool" in version 1. Because the Python MCP SDK's `mcp dev` command now starts version 2, "Execute Tool" is the label a developer sees when testing a server in the browser.